Diners use a restaurant's chat assistant, built on the Claude API, to reserve tables. When the requested time is full, the booking function throws an exception. The developer's workaround catches it and sends back the single word "failed", which gives Claude nothing to work with in its next reply.

Claude API tool use, in which Claude calls functions that the application defines and runs, calls for graceful error handling. When a tool fails, the application should return an informative error message so that Claude can adapt its approach.

For the booking tool, that means replacing the bare word with text that says what went wrong and what remains possible:

```text
No table for 4 is available at 19:00 on Friday. Open times that evening: 18:00 and 20:30.
```

A message like this gives Claude the reason for the failure and the details needed to offer the diner another time.